**`aks.networkPolicy` for self-hosted Claude Managed Agents**

`aks.networkPolicy` in `cma-values.yaml` names the network policy engine of an Azure Kubernetes Service (AKS) cluster: `cilium`, `calico` or `azure`.

```yaml
platform: aks
aks:
  networkPolicy: cilium
```

The engine limits the choice of `egress.mode`, which governs what sandboxes can reach. `closed` and `gateway` require `cilium`, LocalDNS (a per-node DNS proxy) turned off, and extra setup from the release archive's documentation. Other engines stay on `egress.mode: publicInternet`. AKS also needs a node pool with Pod Sandboxing, labeled `cma.anthropic.com/sandbox-node=true` and tainted `cma.anthropic.com/sandbox-node=true:NoSchedule`.